A 400 error greets the developer of a spreadsheet-cleanup agent as he upgrades it. The agent has no helpers, only a stronger model it asks for guidance, so he turned off self-made helpers and left the helper list empty.

Claude Managed Agents (beta) rejects that combination: a request that disables `subagents.inline_agents` (subagents the agent defines itself) while listing no agents fails with a 400. When moving an agent that has an advisor and no subagents from `coordinator` to `multiagent_20261001`, turn delegation off one level higher, at `subagents` itself:

```json
{
  "multiagent": {
    "type": "multiagent_20261001",
    "subagents": { "type": "disabled" },
    "workflows": { "type": "disabled" },
    "advisor": { "type": "enabled", "model": "claude-opus-5-6" }
  }
}
```

The `workflows` line is separate. It stops background workflow runs, which would otherwise be enabled by default, so the agent does all the work itself.